In a chess-coaching app, players should see a small "getting a second opinion" banner whenever the agent consults an advisor. The first version displayed the banner every time a new thread of work appeared, including ordinary delegation to helper agents that analyse openings.

Claude Managed Agents uses a single event type, `session.thread_created`, for several situations. It fires when a subagent thread is spawned in a multiagent session, when an advisor consultation starts, and when a workflow run creates a thread. What identifies the advisor is the thread name, which is `anthropic.advisor`. The banner should appear only when that name matches.

Checking `workflow_run_id` does not separate the two cases here. That field carries a run's id only on threads created by a workflow run, and it is `null` on advisor threads and on spawned subagent threads alike.